**Claude Tag: Claude as a participant in Slack**

Claude Tag is the product that puts Claude to work inside a team's Slack channels. It has its own accounts in the team's tools, and people reach it as they would reach a coworker: someone tags Claude, and Claude Tag takes on the task and carries it through in the thread.

By default, tagging is open to everyone in the paired Slack workspace. A person does not need a Claude account to tag Claude. The answers draw on the tools that the team has connected, which can range from Google Drive to BigQuery to GitHub.

Claude Tag also handles standing work, which it runs on its own once the work is handed over. A routine set for Monday morning, for example, posts its report before anyone has opened Slack.

An administrator's job divides into six decisions:

1. **Where it lives.** This covers the paired workspace and the channels Claude Tag works in.
2. **Who steers it.** Owners hold the admin controls and, on Enterprise, can share most of them through a custom role. Channel members shape their own channel from within it.
3. **What it can touch.** Repositories, credentials, connections and plugins are organized into access bundles that are scoped to different levels.
4. **How it behaves.** Each channel is ambient or mention-only, and written instructions shape the behavior further.
5. **What it remembers.** Channel memory and workspace memory can be opened, edited and deleted.
6. **What it costs.** The organization has a monthly ceiling, and each channel has a limit.

When a question about Claude Tag arises later, the first step is to identify which of these six decisions it concerns.